**Q: Overnight data migration with Claude Fable 5. I don't want to be pinged constantly, but I don't want it dropping tables unasked either. Where's the line?**

Give it three reasons to pause and no others: an action that is destructive or irreversible, a real change in scope, or input that only you can provide. Dropping a table falls under the first reason, so it warrants a question. This checkpoint instruction sets that up for Claude Fable 5:

```text
Pause for the user only when the work genuinely requires them: a destructive or irreversible action, a real scope change, or input that only they can provide. If you hit one of these, ask and end the turn, rather than ending on a promise.
```

The second sentence covers how to stop: with an actual question for you, not a promise about later work.